**Order of steps in the macOS Session Join Pattern**

The macOS Session Join Pattern, a Swift example for the Zoom Video SDK in the Zoom plugin for Claude, runs its steps in a set order. It fetches a video token, initializes the SDK, sets the delegate, joins the session, and then starts video and audio.

```swift
func joinSession(sessionName: String, userName: String) async throws {
  let token = try await tokenService.fetchVideoToken(sessionName: sessionName, userName: userName)

  try videoSDK.initialize(with: initParams)
  videoSDK.delegate = self

  try videoSDK.joinSession(
    sessionName: sessionName,
    userName: userName,
    token: token
  )

  try videoSDK.videoHelper.startVideo()
  try videoSDK.audioHelper.startAudio()
}
```